**Finance wants every vendor charge to run through our AWS account, and our platform team manages permissions in IAM. I'd still like Anthropic to be the one running Claude. Does that combination exist?**

Yes, it is called Claude Platform on AWS. It gives you the Claude Developer Platform through AWS infrastructure while Anthropic remains the operator. AWS supplies three things: requests are authenticated with SigV4 (AWS request signing), AWS IAM controls who has access, and billing goes through AWS Marketplace. That covers both finance and your platform team.

Be careful not to land on Amazon Bedrock by mistake. Bedrock is a separate, partner-operated offering where AWS runs the service, so it doesn't meet your requirement that Anthropic operate Claude.